**Filling the read and write columns**

An engineer at a shipping-label helpdesk is documenting bucket permissions in a two-column sheet, read and write. The row for the replies her team sends about safety cases is still blank on the vendor's side.

In Enterprise Frontier Safeguards (EFS, in beta), those replies are Safety Case Responses, the customer's answers to Safety Cases. Anthropic's access to them in the customer's bucket is read-only. The read column gets a yes: Anthropic can read both Safety Cases and Safety Case Responses, and on Amazon S3 it does so through the review role. The write column gets a no: Anthropic's identities can't write or change Safety Case Responses, on Amazon S3 or on Google Cloud Storage. The Transcripts row, for readable prompts and responses, gets a no under read.